**Generated resource tests in the Anthropic Ruby SDK**

The generated resource tests in the Anthropic Ruby SDK only check shapes against the mock API server. For that reason, the repository's CLAUDE.md sends behaviour tests for patches in `resources/*` to hand-written files. Its example is `test/anthropic/resources/messages/streaming_test.rb`, together with that file's `beta/` twin.